**How do I tell which model wrote the reply when fallback is on?**

*New to this. I enabled the server-side fallback beta on the Claude API, and now I can't tell whether my requested model answered or a backup did.*

Two fields answer that. The top-level `model` names the model that produced the returned message. To learn whether a fallback model ran, look in `usage.iterations`, the list of usage entries for the attempts, for an entry whose `type` is `fallback_message`. That entry is the signal.

A turn answered by the requested model is easy to recognize: `content` has no `fallback` blocks, and `usage.iterations` has no `fallback_message` entry.

Streams add one wrinkle. If the refusal arrives partway through, `message_start` names the requested model, so the final `message_delta` is where you find the `fallback_message` entry.